While a mailing list cleanup grinds through its minutes of work, a marketing assistant on `claude-opus-5-6` asks for last month's campaign statistics and an email template. Its developer had planned to queue such calls until the cleanup was done, to keep things in order.

No queue is needed with async tools on the Claude Messages API. The cleanup call was already answered with a `tool_result` marked `status: "running"`, and Claude calling other tools simply means it has other work. The application answers those calls in the usual way. Once the cleanup has finished, its result goes in the next message the application sends. If it completes while the template is being fetched, that message looks like this:

```json
{ "role": "user", "content": [
  { "type": "tool_result", "tool_use_id": "toolu_03", "content": "Template: spring newsletter." },
  { "type": "tool_result", "tool_use_id": "toolu_01", "content": "Cleanup done: 930 duplicates removed." }
] }
```

Here `toolu_01` is the cleanup call.